**Q: Isn't Hume AI's EVI basically just a customer service bot?**

Customer service is only one of its uses. EVI is Hume AI's voice-to-voice AI platform, and Anthropic's case study on Hume lists five use cases that the Claude-powered platform enables:

- Practice sessions for difficult emotional interactions
- Mental health support conversations
- Customer service interactions
- AI tutoring
- Personal digital assistants

For the practice category, Hume founder Alan Cowen described one customer using EVI for immersive coaching simulations in which managers rehearse delivering feedback to a defensive direct report.